**Q: I just installed the commerce-builder plugin for Claude Code and noticed a skill called commerce-evals. What is it for?**

The commerce-evals skill handles authoring and running behavioral evals for a shopping agent or a merchant agent. It is part of the commerce-builder Claude Code plugin in the GitHub repository anthropics/commerce-agents. Its description lists five topics: the case shape, authoring rules, code graders and judges, the run pattern, and poisoned fixtures, which are listings, reviews, and messages that carry instructions. Skills in the plugin load when a conversation matches their description, and this one is meant to load when you are writing eval cases or rubrics, or deciding how a suite runs.